**"Local mode" in Claude HIPAA coverage**

For HIPAA coverage on Claude Enterprise plans, "Claude Code (local mode)" refers to Claude Code in two places: the terminal and the Code tab of Claude Desktop. "Cowork (local mode)" refers to Cowork in Claude Desktop. These are the forms of each product that the Business Associate Agreement (BAA) covers once the Primary Owner applies the HIPAA configuration, which currently requires an Anthropic account team.